**I planned to bulk-create Claude user profiles tonight for our Enterprise Frontier Safeguards launch. Any reason to hold off?** My script just loops over the customer table.

**Answer:** Yes, one step comes before the script. A platform that offers end customers Enterprise Frontier Safeguards should first classify each of its offerings, because the classification sets how many user profiles it needs. The same order applies if you offer end customers zero data retention on certain models. User profiles are the Claude Platform records that let Anthropic tell one customer's requests from another's, and until each offering is classified you don't know what count your script should produce.